The breakdown-to-next-report skill belongs to the Claude for Manufacturing plugin. It runs a whole chain of steps, which begins with a machine going down and ends with the diagnosis landing in the next day's production report. Along the way it reads inputs that include the sensor window and the maintenance history, together with that history's free-text close-out notes.